**Help! Every single Claude API call bills me a cache write and I never see a read. I have five static system blocks, then a sixth with a timestamp plus the user's message, and `cache_control` is on that sixth block.**

Move `cache_control` to block 5. This is a common prompt caching mistake. The cache entry is a hash of everything through the marked block, so yours includes the timestamp and differs on each call. After that miss, the system looks back through blocks 5, 4, 3, 2 and 1, but writes happen only at marked blocks, so none of those positions ever received an entry.

Block 5 is the last one that stays the same between requests. With the marker there, every request after the initial write reads the cached prefix.